Under the heading "ALL STUDENTS," an integrated science lesson plan presents the shared phenomenon and investigation a single time. The blocks for each tier then describe just the differences, meaning scaffolds, conferring prompts and extension work, without repeating the whole investigation. This layout reflects a principle that every level observes one phenomenon, follows one procedure with the same materials and completes one core explanation task, with only supports varying. Anthropic's `k12-lesson-differentiation` skill labels the principle rule R6, "Invisible modifications."